**Half our engineers call the Claude API from home connections whose addresses change. Would an IP allowlist still work for us?**

It's a poor fit. The organization IP allowlist restricts which IP addresses your requests can come from, and any address you miss can be locked out. With home addresses that keep changing, missing some is likely.

The allowlist is an optional step in securing Claude Managed Agents (beta), and it is worth considering when two conditions hold together: you use the first-party Claude API, and your organization's requests come from fixed public IP addresses that you control. Your remote engineers' connections don't meet the second condition.

If your traffic later comes only from fixed addresses you control, an organization admin is the person who sets the allowlist up.